An industrials analyst covering a conglomerate wants to see at a glance which of its divisions is actually pushing sales up. The equity research tear sheet in the S&P Global plugin, published in Anthropic's `anthropics/financial-services` repository, handles this with its Revenue & Segment Breakdown. The skill calls it essential context, because analysts need to see which business lines are driving growth.

It is a compact table with four columns: Segment, Revenue ($M), % of Total and YoY Growth (year-over-year change). To keep the one-pager tight, it is table only, with no qualitative paragraph. The segment query asks for two fiscal years so that growth can be shown.

The table appears only if the tools return segment data. For a company with none, the skill says to skip the Revenue & Segment Breakdown entirely and not to include a blank or placeholder table.